**`allowedEgressHosts` on an SSH host**

`allowedEgressHosts` is the network access setting in Claude Desktop's managed configuration. In an SSH remote session it reaches the remote host in the form of Claude Code managed settings. This key and `allowedWorkspaceFolders` produce a network and filesystem sandbox, which requires Claude Code's sandbox dependencies to be present on the host. When the host lacks them, commands run unsandboxed, unless the administrator has chosen to refuse such sessions.